An admin who is filling in the Google Admin console for Claude single sign-on (SSO) will be asked for an ACS URL and an Entity ID, plus SCIM credentials if automated provisioning is being enabled. Writing to Support won't produce them. They appear in the Claude organization's own settings, inside the WorkOS setup flow. Because values get copied between the two, the admin begins that flow first and keeps it open alongside the Google Admin console.